A report-building agent for a chain of dental labs has generated half its charts when three tool calls stop for a manager's approval. The manager is on leave. The developer hopes the requests will time out, and plans to approve all three in one batch otherwise.

Claude Managed Agents on Amazon Bedrock (beta) works differently on both points. When a call waits, the session waits with no time limit. It stays that way until your client responds to the confirmation request or interrupts the session. Each confirmation goes in its own request, so three waiting calls need three requests.

Delay has a cost on Amazon Bedrock AgentCore Runtime, which gives each session its own container. A long wait can outlast that container and the files in it, including the charts already made. The app should route approvals to someone available or interrupt the session.